**Q: I thought `/clear` and `/resume` both close the diff pane in Claude Code. Don't they?**

Only `/resume` closes it. `/clear` leaves an open pane up and reads the repository it shows afresh. What the two share is that the diff mod's `command.run` hook forgets the session's state on either command, including the pinned repository.

Opening and closing by hand goes through the `command.run` hook for `diff`. That hook pins the repository when none is pinned and the pane is closed, then opens or closes the pane, says which it did, and remembers the choice. A `/diff` run that starts before the last one has finished does nothing.